The Machine Payments Protocol is an open standard, co-authored by Stripe, that lets agents pay for services themselves. Magnific, the AI creative platform, said in Anthropic's case study that it was working with Stripe to add agentic payments to its MCP server through this protocol. Under the plan, given a brief such as "a launch campaign for the new collection, no more than $50," Claude would price each step, generate the assets and pay as it goes.